**The `/analyze-swap-curve` command in the LSEG Financial Analytics Plugin**

The LSEG Financial Analytics Plugin is a partner-built plugin kept in the anthropics/financial-services repository on GitHub. It packages LSEG's financial analytics MCP tools into workflows that chain several tool calls together. One of these workflows, `/analyze-swap-curve`, builds and analyzes the interest rate swap curve, overlays government yields and inflation breakevens on it, and identifies curve trade opportunities.

Three LSEG tools supply the data. Swap pricing comes from `ir_swap`, interest rate curves come from `interest_rate_curve`, and inflation curves come from `inflation_curve`. For domain knowledge on curve analysis and trade construction, the command points to a skill named swap-curve-strategy.

The work proceeds in six steps. Claude first gathers input from the user, then discovers swap templates, and then builds the swap curve. With the curve in place, it overlays the government curve, decomposes real rates, and finally synthesizes curve strategy views.

That last step determines what the user sees. The command calls for a swap curve table with the government overlay, the curve metrics, the real rate decomposition, and trade recommendations with DV01-neutral ratios. DV01 is the change in a position's value for a one-basis-point move in rates. The order of presentation is fixed as well: a summary of the curve's shape and the key metrics (2s10s and butterfly) comes first, and the detailed tables and a trade idea section follow.